**Glossary: Message Batch calls and values in the Claude Java SDK**

A Message Batch is a group of Claude Messages API requests that is processed asynchronously. The entries below define Java identifiers that appear when batches are managed or sent with beta features.

**`autoPager()`** is called on the value that `list()` returns. It lets code visit the listed batches with `forEach` and read fields from each one:

```java
client.messages().batches().list().autoPager().forEach(b -> System.out.println(b.id()));
```

**`cancel`** is a method of `client.messages().batches()`. Its argument is the ID of a batch, for example `batch.id()`, and its return value is a `MessageBatch` describing the batch that is being canceled.

**`canceling`** is the processing status found on the `MessageBatch` that `cancel` has just returned. Printing `processingStatus()` on that object shows this word.

**`client.beta().messages().batches()`** is the path through which a batch travels whenever it depends on a beta feature. Batches with no such need use `client.messages().batches()`.

**`list()`** is the method of `client.messages().batches()` that lists Message Batches.

**`output-300k-2026-03-24`** is the name of a beta that permits `max_tokens` values as high as 300,000 in batch requests. Java code enables it by passing the string to `.addBeta(...)`. It takes effect on supported models only, and neither Claude Opus 5.6 nor Claude Sonnet 5.6 is among them.

**`processingStatus()`** is the `MessageBatch` method that reports where a batch stands. It returns a class instead of a Java enum, so values such as `MessageBatch.ProcessingStatus.ENDED` are compared with `equals`.